**Questions about mixing models in one Claude conversation with preserved thinking**

Every `thinking` block that a Claude model returns has a `signature` recording the model that produced it and the conversation before it. When the block is replayed, the Claude API runs a *model check* (may this model read the block?) and then a *prefix check* (is the earlier conversation unchanged?).

*My harness edited the first user message. Will moving to a more capable model reset things?*
No. A model that reads another model's block also holds that block to the prefix check, so an edit made before the switch still counts. In an observation on 2026-10-14, a Claude Sonnet 5.5 or Claude Haiku 5.5 block was replayed to Claude Opus 5.5. With the history untouched, the result was an empty list, `[]`. With the first user message edited, the block was dropped as `prefix_binding_mismatch`.

*Then why did an edited request pass when I switched down to an older model?*
The order of the checks explains it. A block that the older model cannot read is removed by the model check and never reaches the prefix check. A request that downgrades and edits at once therefore reports `model_binding_mismatch` and nothing else, even with `prefix_mismatch_behavior` set to `"error"`. The edit is concealed for that one request and has not been repaired.

*Can a model from another provider answer some turns?*
Yes, on two conditions. Its turns go after the existing history as ordinary assistant messages holding `text` and `tool_use` content and no `thinking` blocks, and nothing earlier changes. Under those conditions the earlier Claude thinking remains valid, and so does any Claude Fable 5.1 thinking produced after the non-Claude turn.